Bruno runs the technical side of a recipe website built in PHP. He wants to open its content to AI applications, but after hearing that the PHP library is in a different classification group from Python's, he started sketching a separate Python service just to do the serving.

The extra service is not needed for that reason. All official Model Context Protocol (MCP) SDKs, whatever their tier, support creating MCP servers that expose tools, resources, and prompts. That covers the Tier 1 SDKs, the Tier 2 Java SDK, and the Tier 3 PHP and Kotlin SDKs, as classified in the 2026-07-28 MCP documentation. Tiers reflect feature completeness, protocol support, and maintenance commitment, so Bruno should read what Tier 3 means. He can then build the server in PHP, using php.sdk.modelcontextprotocol.io for installation instructions, examples, and supported protocol revisions.